**Can thinking be turned off on Claude Opus 5.5, Opus 5.6 or Sonnet 5.6?**

No. These three models think on every Messages API request. An attempt to opt out with `"thinking": {"type": "disabled"}` is rejected with HTTP 400, whichever value `output_config.effort` holds. Supplying a thinking budget fails with the same status. Two equivalent choices remain for Claude Opus 5.5, Claude Opus 5.6 and Claude Sonnet 5.6: drop the `thinking` field from the body, or set it explicitly to adaptive thinking with `{"type": "adaptive"}`.